# Handoff memo: the service that keeps customer tokens fresh

You're taking over our Linked billing refresher, which renews the OAuth access token that bills each linked customer for Claude usage. It is built on Anthropic's Python refresh sample. Claude Platform OAuth is a beta, so expect behavior to change.

**What it calls.** There is one outbound request, made with `httpx2`, the package that comes with the Anthropic SDK:

```python
TOKEN_URL = "https://auth.claude.com/v1/oauth/token"
response = httpx2.post(TOKEN_URL, json=request, timeout=REQUEST_TIMEOUT)
```

**When it calls.** The scheduler runs `refresh_connection(connection_id)` for every customer, and the interval must stay under 10 minutes. Most runs make no request to `auth.claude.com`. While more than `REFRESH_MARGIN_SECONDS` (600) remain, the function hands back the stored access token with its expiry. The keyword-only `force=True` skips that wait but can't get past a hold, the flag marking a refresh token as possibly used.

**What is ours.** The sample ships two stubs that raise `NotImplementedError`:

```python
def load_tokens(connection_id: str) -> ConnectionTokens: ...
def save_tokens(connection_id: str, tokens: ConnectionTokens) -> None: ...
```

The first reads a connection's newest tokens from the secret store and the second writes them. The write loop catches `OSError` as a placeholder, and it must be changed to whatever error the store's client raises. `connection_locks` holds `threading.Lock` objects, which protect a single process. Running more than one replica requires a lock that all of them share.

**What to leave alone.** The token we send gets replaced by the refresh, so a late repeat ends that customer's link, and a comment in the code warns against adding retries. Four safeguards follow from that: a per-connection lock, a hold saved before sending, no more than one quick second request, and retries for the store write only.